After adding a hurry-up prompt to a math-olympiad answer checker, its developer spot-checks a few ordinary questions, sees a modest speedup, and nearly reverts the change. The average may tell a different story. Anthropic tested a time-matters sentence plus an elapsed-time clock such as `[elapsed 252s]` on a single Claude Opus 5.5 agent on the Claude API, using Humanity's Last Exam (HLE), a benchmark of expert-written questions with exact answers.

The typical question, meaning the median of per-question ratios, took only 14% less time at 9% lower cost. Average time fell 43% and average cost fell 37%, because the two changes cut a few very long questions short. To judge the technique on this kind of workload, the developer should compare both the median and the average across a full set of questions, including the longest runs.